Claude for Teachers, Anthropic's free offering for verified US K-12 educators, is meant for educators and not for students. Student accounts are not part of it. A school or district that sets up a Claude for Teachers organization is therefore providing Claude to its staff, and the organization doesn't come with accounts for the students they teach.